Dev maintains the ticketing system at a regional internet provider, and he has written custom glue code for each AI project that needed to reach it. A colleague told him that an open standard exists for this kind of connection, and he wants to learn to build with it.

The standard is the Model Context Protocol (MCP), and the Claude Academy course "Building with the Claude API" has a module named after it. The module starts with "Introducing MCP", "MCP clients" and "Project setup". It then covers defining tools with MCP, the server inspector and implementing a client. Two pairs of lessons follow: "Defining resources" with "Accessing resources", and "Defining prompts" with "Prompts in the client". Dev can take the lessons in order to cover tools, resources and prompts, then finish with "Quiz on Model Context Protocol".